A backend developer is building an internal dashboard that shows a friendly label whenever a coworker sets up or drops a second sign-in step. His first draft hard-codes the label "text message" for every row.

The data comes from the Claude Compliance API feed, `GET /v1/compliance/activities`, in the activities `two_step_verification_method_added` and `two_step_verification_method_removed`. In both, the required `method_type` field gives the kind of two-step verification method. It is either `"sms"`, meaning codes sent by text message, or `"unspecified"`. More values may be added over time, so a fixed label or a strict two-value enum could mislabel or reject future activities. A lookup with a fallback handles all of these cases:

```python
labels = {"sms": "Text message codes", "unspecified": "Unspecified"}
kind = activity["method_type"]
label = labels.get(kind, kind)  # show new values as received
```